**Decision guide: does the Bonusly plugin match the task?**

A Claude Code user who is looking through the Claude plugin marketplace can check the Bonusly plugin against four questions. The answers come from the plugin's listing on claude.com.

*Which product is the work being done in?* The listing presents the plugin as a set of tools for Claude Code. A person working in Claude Code is using the product that the description names.

*Does the task involve Bonusly?* The tools in this plugin are Bonusly tools, so it is relevant when the work concerns Bonusly.

*Does the task fall in one of the listed areas?* Three areas are named: recognition, rewards, and reporting. Someone who wants Bonusly reporting tools in Claude Code matches the description, and so does someone who wants tools for Bonusly rewards or for Bonusly recognition.

*Does the plugin carry a verification label?* It does. The marketplace shows "Anthropic verified" on the Bonusly entry.

A person whose task fits these answers can find the plugin under the name Bonusly at https://claude.com/marketplace/plugins/bonusly.